A curriculum developer has reworded part of `k12-check-for-understanding`, the skill that builds a 1–3 item formative check for a math standard. He wants to see whether the edit works before sending it to anyone, and he is looking for a command to run.

The skill lives in anthropics/k12-teacher-skills, the GitHub repository of agent skills included with Claude for Teachers. Under the heading "Running tests", its CONTRIBUTING.md gives one instruction: "To test the skill or your changes, load them into Claude." No test command appears there. The developer therefore checks his edit by loading the modified skill into Claude. The same method applies to someone who has changed nothing and simply wants to test a skill as it stands.